A site reliability engineer is setting timeouts for a Claude connector that receives slide decks. She needs to know how long the server should remember a pending upload, and how that relates to the storage links.

Claude's file transfers use the experimental MCP File Uploads and Downloads extension (`io.modelcontextprotocol/files`). On the first tool call, the server returns upload targets, the URLs that receive the bytes, and `requestState`, a string that Claude sends back on the second call. `requestState` should expire after about an hour, or about two hours if the server returns several targets.

The order of expiry matters: each target has to stop working before `requestState` expires. Targets also have a minimum life of 20 minutes, or 75 minutes for several targets. She sets single links to 30 minutes with a one-hour state, and batch links to 90 minutes with a two-hour state. Breaking changes are expected.